Past acquisitions enter an initiation report drafted with Anthropic's initiating-coverage skill only where they apply. In that case each deal gets a row giving its date, target, acquirer, deal value ($B), EV/Revenue and EV/EBITDA multiples (EV is enterprise value) and premium. Medians for both multiples and for the premium sit in a final row, and a discussion of typical industry premiums comes next under the heading "Control Premium Analysis". The skill's report template, in the equity-research plugin of anthropics/financial-services, calls this material Precedent Transactions.